A team tuning a Claude workload for speed could pick its criteria after seeing which option they favor. To prevent that, the report file receives the plan and the decision rules ahead of any comparison. Results follow the same discipline: one stage is recorded, and only then is the next one read. A rule may still be revised, provided its reason appears next to it. This practice of writing the rules down first is part of the measured latency search, the staged procedure that weighs many changes against each other on an eval.